# Design note: host differences that affect an MCP App widget on claude.ai web and Claude iOS

An MCP App widget that keeps only its newest copy active holds an election key, minted by the server and delivered in the `toolresult` event. Two parts of the design depend on which Claude host runs the widget.

## Caching the election key

On claude.ai on the web, `hostContext.toolInfo.id` can keep the same value when a widget loads again. That allows a cache: write the resolved server key to `localStorage` under that ID, and use it on the next mount until `toolresult` arrives. If the event brings a key, that key takes over from then on.

Claude iOS behaves differently. When a stored conversation is rehydrated there, `toolInfo.id` is `undefined`, which leaves nothing stable to key a per-instance cache on. The widget should detect this and skip caching. The cache is therefore an optimization, and the election must not rely on it for correctness.

## Requests from host to widget

A host can send requests to the widget, including `ping`, a liveness check, and `ui/resource-teardown`, which asks the widget to clean up before it is unmounted. A minimal `postMessage` bridge written by hand drops such requests without any error.

| Host | `toolInfo.id` | Host requests |
|---|---|---|
| claude.ai on the web | Can stay the same across loads | Sends neither `ping` nor `ui/resource-teardown` to widgets |
| Claude iOS | `undefined` on rehydration of a stored conversation | Sends `ui/resource-teardown` only when the user navigates away from the conversation |

Given this behavior, a bridge that ignores these two requests loses nothing on these hosts.